Priyanka runs the Linux workstations of a university geophysics lab. She wants every researcher's copy of Claude Desktop on 3P to pick up the lab's add-on, and she wants researchers to be able to read its files without being able to edit them.

On Linux, Claude Desktop 18.35363.0 or later loads plugins from the organization plugins directory at `/etc/claude-desktop/org-plugins/`. She creates the folders in a terminal:

```bash
sudo install -d -m 755 /etc/claude-desktop /etc/claude-desktop/org-plugins
```

`root` should own the directory, everything in it, and the `/etc/claude-desktop` folder above it. Group and others get read access but no write access. That means mode `755` for folders and for the programs and scripts that a plugin runs, and `644` for other files. The restriction matters because Claude Desktop treats this directory as administrator-provisioned.